A fitness instructor's developer built a Zoom App that draws a branded picture while using the camera view. The drawing step fails, and he can't see anything wrong with the picture or the call.

The call is `drawImage`, used in the Zoom Apps SDK's camera mode. The troubleshooting guide in the Zoom plugin, part of Anthropic's knowledge-work-plugins repository, attributes this failure to a component it abbreviates as CEF not being ready.

Because the cause is readiness, the guide's solution is to try again: add a retry with exponential backoff, meaning that the wait between attempts grows by a multiple each time. A failed `drawImage` in camera mode is followed by a short pause and another attempt, then a longer pause if that also fails. The guide refers readers to its camera-mode example for this pattern.